**Q: What's the exact call for listing what one Managed Agents session produced? I want to get the beta flag right.**

Use the List operation of the Files API with the `scope_id` filter. The HTTP form is `GET /v1/files?scope_id=...`. In the TypeScript SDK, pass the `managed-agents-2026-04-01` beta in `betas`, next to `scope_id`:

```ts
const files = await client.beta.files.list({
  scope_id,
  betas: ["managed-agents-2026-04-01"],
});
```

The `scope_id` value selects the Claude Managed Agents session you care about, and the results cover the files that session wrote to `/mnt/session/outputs/`. To fetch the contents of any listed file, call `client.beta.files.download(id)`, which maps to `GET /v1/files/{id}/content`.